**Questions and answers: one MessageDisplay hook for interactive and non-interactive Claude Code runs**

*What does the hook get to work with?*

MessageDisplay is the Claude Code hook event that lets a script replace assistant text on screen. Its input has the common hook fields plus five more. `turn_id` is the current turn's UUID, `message_id` identifies the message, `index` and `final` locate the call within the message, and `delta` is the new text.

*How much text is in `delta`?*

That depends on the mode. In an interactive session it is the lines that completed since the previous batch, newlines included. In an Agent SDK query or a `claude -p` run, the hook is called once per message and `delta` holds all of it.

*Can a line be cut in half?*

Only at the end. Every batch consists of whole lines except the final one, which may finish mid-line.

*Does the last batch always contain text?*

No. When an interactive message ends on a newline, the final batch arrives with an empty `delta`. A script that waits for the end of a message should test `final` and not rely on receiving a non-empty `delta`.

*How does the script change what is shown?*

It prints JSON like this, and Claude Code displays the value in place of the delta:

```json
{
  "hookSpecificOutput": {
    "hookEventName": "MessageDisplay",
    "displayContent": "Here is the plan:\n"
  }
}
```

*What if a batch should stay as it is?*

Leave `displayContent` out of the response, and the original text is displayed.